A grandfather named Tobias wants to make a rolling toy for his granddaughter's birthday. He can picture it clearly and explain it in words, but he has no digital model to work from.

Claude 3D Builds, a Claude feature that Anthropic announced in beta on Dec 21, 2026, starts from that kind of explanation. Anthropic summarizes it this way: "Describe an object you want to make, and Claude designs a 3D model you can refine, test, and build." Tobias would describe the toy, and Claude would design the 3D model. He could then refine the model, test it, and build it. Anthropic names these three stages "Design it," "Try it," and "Build it," covering the path from his first description to parts and step-by-step instructions.